**Value shapes for a `shared` key**

A `shared` key in `differentiation.json`, the baseline file of Anthropic's k12-lesson-differentiation skill, can hold a string, a block, an array of blocks, or a faceted object with separate teacher and student content.

```
<any key you choose>: string
 | block | block[]
 | {teacher: …, student: … or null, stimulus?: block[]}
```

Key names carry no special rendering. The one exception is `standard`, which assembles `standard_code` and `standard_text`.